`listChanged` and `subscribe` are the two optional features of the `resources` capability in the Model Context Protocol (MCP) 2026-07-28 specification. `listChanged` says whether the server will emit notifications when its list of available resources changes. `subscribe` says whether the server supports update notifications for specific resources, namely those that a client requests through `subscriptions/listen` using the `resourceSubscriptions` filter.

```json
{
  "capabilities": {
    "resources": {
      "listChanged": true,
      "subscribe": true
    }
  }
}
```